**`evaluated_permission` on Managed Agents tool calls**

`call.evaluated_permission` is the fallback state that the Claude Managed Agents reference custom tool loop (Python 3.11+, `anthropic` 2.19.0+, beta sessions API) uses when it has tracked nothing for a tool call. With `ask`, any tool type gets the `confirm` step, which prompts the user. With `allow`, only an `agent.custom_tool_use` call gets the `run` step. Denied and closed calls need nothing, and an unrecognized value on a custom tool call raises.

```python
def next_step(call):
    state = states.get(call.id, call.evaluated_permission)
    if state == "ask":
        return confirm
    if call.type != "agent.custom_tool_use" or state in ("deny", "closed"):
        return None
    if state == "allow":
        return run
    raise RuntimeError(f"Not running {call.id}: its permission is {state}")
```